**Session threads in Claude Managed Agents**

A session in Claude Managed Agents, a beta part of the Claude API, can hold several threads: a primary thread and child threads that are spawned later. The List Session Threads endpoint returns the threads of one session. It is a `GET` request to `/v1/sessions/{session_id}/threads`, and the `session_id` path parameter is the string that says which session to read.

The response has two top-level fields. The `data` field is an array of `BetaManagedAgentsSessionThread` objects, and `next_page` is a pagination cursor that is either a string or null. The array has a defined order: the primary thread comes first, and the children follow in the order in which they were spawned.

The example response shows what a thread looks like. This excerpt leaves out the nested `agent` and `usage` objects, which the full thread also carries:

```json
{
  "id": "sthr_011CZkZVWa6oJjw1rgXZpnBt",
  "archived_at": null,
  "created_at": "2026-03-15T10:00:00Z",
  "parent_thread_id": null,
  "session_id": "sesn_011CZkZAtmR3yMPDzynEDxu7",
  "stats": {
    "active_seconds": 0,
    "duration_seconds": 0,
    "startup_seconds": 0
  },
  "status": "idle",
  "type": "session_thread",
  "updated_at": "2026-03-15T10:00:00Z",
  "workflow_run_id": null
}
```

Prefixes tell the identifiers apart: the thread's own `id` begins with `sthr_`, while the `session_id` begins with `sesn_`. The `type` is `"session_thread"`. Three fields are null in this example, namely `archived_at`, `parent_thread_id` and `workflow_run_id`, so code that reads them has to accept a null value. Timing lives in `stats`, which holds three counts of seconds: `active_seconds`, `duration_seconds` and `startup_seconds`.